The resolved-address check in Anthropic Sandbox Runtime (srt) is a step the proxy performs before it dials an allowed hostname directly. It resolves the name once, discards every address that falls in a denied set, and connects to an address that survives. No second lookup takes place, so the address that passed is the one dialed. The check exists because the allow and deny lists match by name, while whoever controls a permitted name's DNS, or any label under a permitted wildcard, controls what that name resolves to.